**We really do need two secrets on the wire. Is that gone in `2026-10-21`?**

*One token gets us past the company gateway, and the API key is for Claude behind it.*

It still works if you set the key header by hand. SDK clients for Claude API version `2026-10-21` hold one credential, so let that be the gateway token and add the key as a default header. In Python, pass the token as `auth_token` and set `X-Api-Key` in `default_headers`. In TypeScript, keep `authToken` and set `X-Api-Key` in `defaultHeaders`:

```typescript
const client = new Anthropic({
  authToken,
  defaultHeaders: { "X-Api-Key": apiKey }
});
```

The gateway has a job too: it must remove its `Authorization` header before forwarding, because the Claude API expects one credential for each request.